**Do I need to shrink screenshots myself before attaching them in Claude Code? I just got "Unable to resize image."**

Usually not. Claude Code normally downscales large attached images automatically before it sends them to the Claude API. A message starting with `Unable to resize image` tells you that step failed: Claude Code either couldn't decode the file or couldn't get it small enough to fit the API limits. Read the rest of the message, since it says what to do next.

Don't treat the pixel figure as fixed. One error may quote `2000x2000px` while another quotes a different limit, such as `2576x2576px`. Work from the number shown in your own error.